**The `file` object during a replacement upload (Inference hooks)**

The `file` object in an Inference hooks file frame mixes two sources when an upload replaces a stored file. `file_name` is taken from the file already in storage. Every other field, including `media_type`, `size_bytes`, `sensitivity_labels`, and `content`, describes the incoming file. The frame offers the AI security server nothing that separates a replacement from a new upload. Inference hooks are limited to Claude Enterprise organizations, and file checks are in beta.